**Decision guide: connection trouble behind a proxy in Claude Code 2.1.331**

Claude Code 2.1.331 added several tools for diagnosing and working around network problems. The symptom determines which one applies.

*It is unclear whether the API is reachable at all.* Run the diagnostic command:

```bash
claude doctor
```

Its output now has an API connectivity section. That section reports whether the API can be reached and gives the HTTP status or the error. When no test was made, it explains why.

*A proxy cuts off compressed model responses.* The environment variable `CLAUDE_CODE_DISABLE_RESPONSE_COMPRESSION` makes Claude Code ask for uncompressed responses. The changelog attaches a warning: the variable is not advised yet for self-hosted runners or Remote Control.

*A Claude apps gateway sends sign-in through a proxy, and the proxy should receive the identity provider's hostname.* Set this variable for the gateway:

```bash
CLAUDE_GATEWAY_IDP_CONNECT_BY_HOSTNAME=1
```

It works together with `oidc.use_proxy: true`. With both in place, sign-in requests hand the proxy the hostname of an `https` identity provider (IdP), and they do so even when `NO_PROXY` is set.

*Requests go through, and the question is what each one used.* Look at the `claude_code.llm_request` trace spans, the tracing records for model requests. Version 2.1.331 gave them the attributes `gen_ai.usage.*`, `gen_ai.response.model` and `gen_ai.operation.name`. When reading the numbers, note that `gen_ai.usage.input_tokens` counts prompt cache tokens as part of its total.

The compression variable concerns model responses, whereas the gateway variable concerns sign-in requests, so the two address different traffic through a proxy.